A computer science student named Tobias is about to list his first Model Context Protocol (MCP) server publicly. He worries that he won't be able to tell from the terminal whether the upload worked, or where it went.

The `mcp-publisher` CLI, the official tool for the MCP Registry (a metadata catalog of MCP servers, currently in preview), reports both. After he has prepared `server.json` and logged in, running `mcp-publisher publish` sends the metadata to `https://registry.modelcontextprotocol.io` and prints output like this:

```text
Publishing to https://registry.modelcontextprotocol.io...
✓ Successfully published
✓ Server io.github.my-username/weather version 1.0.1
```

The first line names the destination. "✓ Successfully published" confirms success, and the last line repeats the server name and version, which Tobias can compare with the `name` and `version` values in his `server.json`.